**Allowlist of model IDs for resumption?**

*I want my router to send `resumption` only for models that support Resumable Messages. Exact IDs, please.*

Resumable Messages, the beta feature that lets one assistant turn span several requests, support fourteen Claude models:

- **Fable:** `claude-fable-5-2`, `claude-fable-5-1`, `claude-fable-5`
- **Mythos:** `claude-mythos-5-2`, `claude-mythos-5-1`, `claude-mythos-5`
- **Opus:** `claude-opus-5-6`, `claude-opus-5-5`, `claude-opus-5`, `claude-opus-4-8`
- **Sonnet:** `claude-sonnet-5-6`, `claude-sonnet-5-5`, `claude-sonnet-5`
- **Haiku:** `claude-haiku-5-5`

`claude-opus-4-8` is the only 4.x model on the list, and `claude-haiku-5-5` is the only Haiku. Requests that you manage yourself also need the `resumption-2026-10-08` beta header. A supported model doesn't guarantee a resumption token, because a short response might not get one.